**Q: Getting a 400 when I send `eager_input_streaming` on Claude Models on Google Cloud (Anthropic managed). Is fine-grained tool streaming unsupported?**

Fine-grained tool streaming is listed as supported on Claude Models on Google Cloud (Anthropic managed), as a generally available feature and not a beta. The support comes with one caveat, and it is the case you hit: if `eager_input_streaming` returns a 400, leave the field off.

So drop `eager_input_streaming` and send the request again. If one codebase serves several platforms, making the field easy to switch off lets you handle this without other changes. Where requests with the field succeed on this Anthropic-operated platform, you can keep it.